In the Claude Cookbook tutorial on Programmatic Tool Calling (PTC), published November 24, 2025, the agent's final Claude API response carried the stop reason `end_turn`. PTC lets Claude write code that calls tools inside the code execution environment. The run used `claude-sonnet-4-6`, and its last response held two content blocks. The first was a Code Execution Result marked as a success with exit code 0, containing the stdout of the code Claude had written. The second was a text block in which Claude summarized the findings.